Crossword solvers ask a puzzle app for hints, and the developer wants to cap how long the model deliberates on each one. His plan is a fixed token allowance for reasoning, with zero for the easy Monday grids.

Neither half of the plan works on Claude Sonnet 5.6: a Messages API request can't set a thinking budget, and it can't turn thinking off. That leaves effort, set in `output_config.effort`, as the only request parameter that controls how much Claude Sonnet 5.6 thinks. In Python:

```python
client.messages.create(
    model="claude-sonnet-5-6",
    max_tokens=4096,
    output_config={"effort": "low"},
    messages=[{"role": "user", "content": "Hint for 'Capital of Peru', 4 letters"}],
)
```

At `"low"`, Claude Sonnet 5.6 thinks less and can skip thinking on simpler requests, which suits the easy grids. It also checks its work less at that level, a cost to weigh before using it on cryptic clues.